# Troubleshooting: "auto mode unavailable for this model"

**Applies to:** Claude Agent SDK, Python and TypeScript.

**Symptom 1.** A request to enable auto mode, the permission mode named `auto`, fails with this error:

```
Cannot set permission mode to auto: auto mode unavailable for this model
```

**Cause.** The session's active model is one that auto mode doesn't support. Both `set_permission_mode("auto")` in Python and `setPermissionMode("auto")` in TypeScript fail with this message for as long as such a model remains active, so repeating the call without changing the model produces the same result.

**How a session ends up here.** A session that was running in auto mode was switched to an unsupported model through `set_model()`, `setModel()`, or `applyFlagSettings()`. On Claude Code v2.1.299 or later, that switch moves the session to the `default` permission mode. The application then tried to restore auto mode before it had changed the model.

**Fix.** Two steps are needed, in this order:

1. Switch the session to a model that auto mode supports.
2. Call `set_permission_mode("auto")` or `setPermissionMode("auto")`.

**Symptom 2.** The session is back on a supported model and no error appears, yet it is still in `default` mode.

**Cause.** Only the first step was carried out. Changing the model back does not change the permission mode, and the session remains in `default` until the application asks for auto mode explicitly.

**Fix.** Make the call from step 2 now that the supported model is active.